A systems administrator covering for a colleague needs an automation built today. He has heard that the team's tool comes in several specialized parts, and he does not know which one to call up first.

With the CrowdStrike Falcon Fusion plugin from the Claude marketplace, he does not need to choose. The plugin has five skills, for orchestration, authoring, deployment, execution, and lookup file management. It also includes a skill router hook, a component that detects workflow intent in a request and loads the correct skill before Claude starts working. His part is to describe the Falcon Fusion workflow he wants to build, in natural language. The hook recognizes what the request is about, and the matching skill is in place before Claude begins.